Environment variables can be handed from a Claude Code hook to the shell commands Claude runs afterward in the session by writing them to a designated file. The path of that file is in `CLAUDE_ENV_FILE`. SessionStart, Setup, CwdChanged, and FileChanged hooks can read it, and hooks for other events cannot. It is also unavailable to hooks executed by PowerShell, which covers those configured with `"shell": "powershell"` and those on Windows machines lacking Git Bash, where PowerShell is the default.